To let people watch from anywhere without an in-person seat, Anthropic announced live streams of three developer events: San Francisco (May 6), London (May 19) and Tokyo (June 10). Access to a stream required registering, after which Anthropic planned to send further details as the date approached. These streamed events were the three Code with Claude days.